While writing onboarding notes for her team, a developer of a concert ticketing app reaches the part about using Claude on a phone. Colleagues often open the side menu and type into the search panel there. The company runs Claude Enterprise with its own encryption key, and she wants the notes to say accurately whether those typed words stay under it.

They might not. The search panel in the side menu of the Claude mobile apps counts among the search boxes that look up items, such as projects or artifacts, by name. Those boxes send what is typed in the request URL, so in an organization with customer-managed encryption keys (CMEK), the terms might be recorded in logs outside the organization's key.

Her notes should list the side-menu panel with the other name-lookup boxes on the web and in the apps, which behave the same way.